Current Zoom pricing should be checked before relying on the per-minute rates in the Zoom plugin's Video SDK cost calculator, because those numbers are marked as an example. To make sure every remaining minute gets billed, the last of the four tiers has no finite ceiling and uses `upTo: Infinity`. The "Minutes Calculation for Billing" guide of this partner-built plugin in anthropics/knowledge-work-plugins holds these values in a constant named `PRICING_TIERS`.

```javascript
// Pricing tiers (example - check current Zoom pricing)
const PRICING_TIERS = [
  { upTo: 10000, pricePerMinute: 0.0050 },
  { upTo: 50000, pricePerMinute: 0.0040 },
  { upTo: 100000, pricePerMinute: 0.0030 },
  { upTo: Infinity, pricePerMinute: 0.0025 }
];
```